**Labeling a Managed Agents session on Amazon Bedrock**

A caller that wants to tag a session with its own labels, such as a team name or a job number, can do so when creating it. Up to 16 labels fit. Each key may run to 64 characters and each value to 512, and every value is a string, so a number is sent in quotes. In the beta Create Session request for Claude Managed Agents on Amazon Bedrock (`POST /anthropic/v1/sessions`), these labels go in the optional `metadata` map.

```json
{"metadata": {"team": "billing", "job": "17"}}
```